A developer who runs Claude on Amazon Bedrock and wants a token count signs the request with AWS credentials: the access key ID, the secret access key and the session token. The region fills two places, the hostname and curl's SigV4 option, and the version header is `anthropic-version: 2026-10-21`. The target is the `count_tokens` endpoint on the `bedrock-mantle` host:

```bash
curl https://bedrock-mantle.$AWS_REGION.api.aws/anthropic/v1/messages/count_tokens \
    --aws-sigv4 "aws:amz:$AWS_REGION:bedrock-mantle" \
    --user "$AWS_ACCESS_KEY_ID:$AWS_SECRET_ACCESS_KEY" \
    -H "x-amz-security-token: $AWS_SESSION_TOKEN" \
    -H 'anthropic-version: 2026-10-21' \
    -H 'Content-Type: application/json' \
    -d '{
          "model": "anthropic.claude-opus-5-5",
          "messages": [{"role": "user", "content": "Hello, world"}]
        }'
```